Priya, a graduate student writing a seminar paper on AI user agreements, found four tidy bullet points about Anthropic's 2024 revision. She planned to quote them as though they were the agreement itself and skip the longer document.

That shortcut would misstate what she found. The Claude Help Center article "Terms of Service Updates" offered only a summary of key changes to Anthropic's Consumer Terms of Service, which took effect on April 15, 2024. Its four points covered enhanced clarity, the definition of "Providers," software updates, and open source software. In the same article, Anthropic encouraged users to read the updated Terms of Service in full. Priya can cite the article as Anthropic's own overview of the key changes in that update. For any claim about the wording of a clause, she should quote the full Consumer Terms of Service.